You have written a `SKILL.md` file describing your team's contract review process and want Claude to use it in Claude API requests. In Claude Code, placing the directory on disk would be enough, but the Claude API works differently: a custom Agent Skill has to be created and uploaded there first. The endpoints for that step sit under `/v1/skills` and are called the Skills API.